Approving a server that a project defines in `.mcp.json` and toggling a server in the `/mcp` panel are separate things in Claude Code, stored under four easily confused names. Toggle choices for Model Context Protocol (MCP) servers go into `disabledMcpServers` or `enabledMcpServers`. Those two have no relation to the approval settings, which you can recognize by the `json` in their names: `enabledMcpjsonServers` and `disabledMcpjsonServers`.